**Comparison: Task 1 research parts and their place in the report**

The initiating-coverage skill in the equity-research plugin of Anthropic's financial-services repository writes company research in Task 1 and reuses it verbatim in Task 5, where the DOCX report is assembled. The table sets the length of each research part beside the level 1 heading under which that subject appears in Company 101, the company background on pages 6-17.

| Task 1 part | Words | Company 101 heading |
|---|---|---|
| Company description | 800-1,200 | Company Overview |
| Company history | 800-1,200 | Company History |
| Management bios | 1,000-1,400 | Management Team |
| Products & services | 700-1,000 | Products & Services |
| Customers & GTM | 500-700 | Customers & Go-to-Market |
| Industry overview | 800-1,200 | Industry Overview |
| Competitive landscape | 700-1,000 | Competitive Landscape |
| TAM analysis | 500-700 | Market Opportunity |

Management bios are the longest part. The customer and TAM parts are the shortest.

A ninth reused part, the risk assessment, is not one of the eight Company 101 headings. It is formatted as the Investment Thesis & Risks section instead. The skill sets it at 600-900 words, pulled from the Task 1 document, and specifies its internal shape: 4 categories holding 8-12 risks altogether, with each risk described in 50-100 words.